A factory scheduling tool hands Claude hard planning puzzles. Now and then Claude reasons for so long that the output limit runs out with no schedule written. The developer's workaround is to resend the puzzle from scratch, and she would prefer to carry on from the work already done.

Resumable Messages, a beta feature of Claude Platform, address this. They let Claude pick up the same line of reasoning in another request.

The underlying cause is that thinking, Claude's work on a problem before it answers, counts toward `max_tokens` in the Messages API. A long stretch of it can exhaust the limit before any answer appears. Raising `max_tokens` or lowering effort, the setting for how readily and deeply Claude thinks, are the other remedies. When her goal is to continue the unfinished reasoning, Resumable Messages are the fit.